**Q: My understanding is that Claude's Planday integration only works one shift at a time, so it's no help for planning a whole week. Is that right?**

No, it is not limited to single shifts. The early-access Planday integration for Claude supports two ways of working. You can draft, assign and publish shifts individually, handling each one as it comes up. You can also ask Claude to factor in upcoming events and help you quickly coordinate next week's schedule. So individual shift handling is one option, and help with coordinating the coming week's schedule around events is the other.